For a workspace's Sealed Safety Data to be kept in your Amazon S3 bucket, Anthropic needs a way in, and you grant it in two places. At the level of your cloud organization, you update the policies to allow access from select external accounts, and this happens before anything is created. Next come the bucket and its encryption key. The access to that bucket is then provided by roles, which you create in your cloud account. These steps belong to customer-owned storage in the Enterprise Frontier Safeguards beta.